A data analyst at a music-lesson platform wants to chart how quickly video use changes from one month to the next, but the platform launched in March, so February has nothing to compare against. The year-to-date example in the partner-built Zoom plugin's minutes-calculation guide (anthropics/knowledge-work-plugins) covers this case inside `getYTDUsage()`. It measures month-over-month growth in participant-minutes, the summed session time of all participants, as `(curr - prev) / prev * 100`, formatted to one decimal with a percent sign.

```javascript
const prev = monthlyBreakdown[i - 1].participantMinutes;
const curr = monthlyBreakdown[i].participantMinutes;
growthRates.push({
  period: monthlyBreakdown[i].period,
  growthRate: prev > 0 ? ((curr - prev) / prev * 100).toFixed(1) + '%' : 'N/A'
});
```

When the previous month is zero, the rate is `'N/A'` and no division happens, which is what March would show. A move from 2,000 to 2,500 minutes yields `'25.0%'`. The loop starts at index 1, so January has no entry.